**Q: I'm nervous about moving our Claude Desktop users to the Enterprise Admin Console. Will their old sessions vanish? And can I let people sign in while I'm still adjusting settings?**

Their earlier work remains on each device. If automatic import is on, Claude Desktop copies that work on the same device so that it shows up under your organization.

Hold off on sign-ins, though. With automatic import on, the app migrates a device's work only once, and it does so the next time it starts after the user signs in to your organization. Complete the console configuration first, then invite users to sign in.